**Zero data retention sessions in the Compliance API: shortened, or gone? And is HIPAA readiness the same rule?**

They are left out altogether. Any session for which zero data retention is in effect is excluded from Compliance API session transcripts. HIPAA readiness follows a different rule, which narrows coverage instead of removing it. An organization with HIPAA readiness enabled still gets local session data (sessions that users run on their own machines or in Claude add-ins), but only for Cowork and Claude Code, and that data is stored for 30 days. Local sessions from other Claude products are not returned for such an organization.